**Tracing three requests through the signature check on Opus 5.5**

Consider a travel-planning agent on Opus 5.5, a model with preserved thinking, calling the Claude API three times.

**Request 1.** The app sends a top-level `system` prompt, two `tools` and a user message. The reply contains a `thinking` block. Its `signature` records two things: the model that wrote the block, and the conversation behind it, meaning the `system` prompt, the set of `tools` and all messages preceding the block.

**Request 2.** The app resends everything unchanged, including the block, and appends the user's next message. The API rebuilds the conversation record from what arrived and compares it with the `signature`. They match. Whether the current model can read the block is settled by a separate model check, and the model has not changed here. An app that always behaves this way never notices that a check exists.

**Request 3.** Between turns the user connects a hotel-search plugin, and the app adds a third tool to `tools`. No message was touched, yet the recomputed record differs, because the tool set is part of what the earlier signatures captured. The same would happen had the app re-rendered its `system` prompt with different text.

The mismatch ends in one of two ways:

| Behavior | Result |
|---|---|
| `drop_block` | The reasoning after the edit point is lost |
| `error` | The request fails |

When hunting for an edit, compare `system` and `tools` between consecutive requests along with the messages.